# The Delete External Key endpoint of the Claude API

The organization part of the Claude API includes an endpoint called Delete External Key. It removes one external key config from an organization, and it is addressed as follows:

```
DELETE /v1/organizations/external_keys/{external_key_id}
```

The config to delete is named in the URL itself. The endpoint has a single path parameter, `external_key_id`, which is a string holding the ID of the External Key. Its maximum length is 2048.

One request header is defined for the endpoint, `anthropic-version`. It takes a string and is optional. The example requests for the endpoint all send it with the value `2026-10-21`, written as `anthropic-version: 2026-10-21`.

Deletion has a precondition. A config cannot be deleted while it is in use by a workspace: if any workspace still references the config, the Claude API rejects the request. A single remaining reference is enough to cause the rejection, so a config qualifies for deletion only when no workspace refers to it.

When the deletion succeeds, the API answers with a small confirmation object. Its `type` field is `"external_key_deleted"`, which identifies the object as the result of this operation. Its `external_key_id` field is a string that holds the ID of the External Key that was deleted. The name `external_key_id` therefore appears on both sides of the exchange: the caller supplies it in the path, and the response reports it back in the body.